Risk and controls assessments and program planning were two tasks that some teams at a large financial firm handled with Claude Code, by Anthropic's account of November 9, 2026. A third task, converting requirements directly into engineering backlogs, belonged to product teams working with Claude. All of these teams were at JPMorganChase, which was extending Claude to employees beyond engineers.